Every job at a translation agency uses one shared glossary, so the developer built a lock that lets only one job run at a time on the server. Throughput is poor, and she wants jobs to overlap.

Her agent runs on Claude Managed Agents (beta, Claude API) in a self-hosted environment, with the glossary attached as a memory store. The worker, the process that runs sessions on her host, mounts each store at a fixed path under `/mnt/memory/`. Two sessions would need that same path, so they cannot mount one store on one filesystem simultaneously.

The lock can go once each session has a filesystem of its own. The sandbox-per-session pattern provides that automatically. She needs no extra machines, since a single host can run many such sandboxes. The sandbox image must include a writable `/mnt/memory`.